**A 403 while approving a spend limit increase**

An organization admin's script might receive HTTP status 403 when it tries to approve a member's pending spend limit increase request through the Claude Admin API. The call in question is a POST to `/v1/organizations/spend_limit_increase_requests/{spend_limit_increase_request_id}/approve`. Only one endpoint-specific error is defined for it, and that error uses status 403. To see whether this is the case, the script checks `error.details.error_code` in the response body for the value `sandbox_egress_restricted`.